A podcast hosting company's tooling hands its developer a binary certificate file and a password-locked 2,048-bit RSA key. These are meant to secure Claude's access to the episode-scheduling tools, and the developer wants to know what must change before using them.

For an MCP tunnel in Claude Enterprise, a server certificate that you issue yourself is supplied as two files in PEM, the text encoding for certificates and keys:

```text
tls.crt
tls.key
```

The binary certificate therefore has to be exported as PEM, and the key has to be saved without a passphrase, because none is permitted. The key type can stay. RSA qualifies at 2,048 bits or larger, and the other accepted type is ECDSA on one of the named curves P-256, P-384, or P-521. These rules concern only server certificates that you issue.